**We queue workflow tool calls and a worker answers them whenever it gets to them. Occasionally a result bounces with a 400. Is that a bug?**

It's expected when the worker is too late. In Claude Managed Agents (beta), once a dynamic workflow run finishes with a thread, or the run ends, any call from that thread still waiting on you is void. The server writes no result for it and can refuse a later tool result with a 400. Late tool confirmations are easier to misread: they return 200, and that status doesn't mean the tool ran. Interrupts are the exception to keep in mind. After a `user.interrupt`, a run thread's call might still be waiting on you, so answer each one instead of dropping it from the queue.